After an engine change in the anthropics/healthcare contracts plugin code, citation handling should show two results: each entry in `cites: [{doc_id, lines, has}]` returns one citation marked `kind:"exact"`, and a deliberately bogus `has` gets only its own row rejected, leaving the batch intact. Both checks happen at the `find` step. That step sits third in the core chain laid out by the contracts `verify` skill:

```
corpus_prepare (temp dir with a .txt) → write runs/briefs → find → coverage
```